**Primary Owner email (optional)** is a field in the **Add organization** section of the Claude for Government Organizations page. Filling it in creates an account for the new organization's first Primary Owner. It should be used only for a person who has no account in the tenant yet, and the address has to be on one of the tenant's verified domains. No invitation goes out, so the tenant administrator must tell that person where to sign in.